By default, a turn in Claude Code ends when a prompt-based hook, one where a Claude model returns a JSON decision, answers `"ok": false` on `PostToolUse` or `PreToolUse`. The `reason` shows up in the chat as a warning line, and for `PreToolUse` the tool call is denied. To have Claude read the `reason` and carry on instead (delivered as the tool error in the `PreToolUse` case), add this field to the hook:

```json
"continueOnBlock": true
```